A business with neither Gusto nor QuickBooks Payroll connected gets no payroll comparison in its monthly close, and Claude is instructed to say so by stating that the exported close packet carries no payroll column. With either connector in place the comparison goes ahead, since the two are peers. This condition governs Step 5a, the Payroll cross-check, of the month-end-prep skill in Anthropic's Small Business plugin.